**Q: I've worked with IDMP for a while. Am I right that the analysis skill in TDengine's plugin for Claude does some checking around creating an analysis, and isn't only for looking them up?**

That's right. The idmp-analysis skill, part of the TDengine IDMP Plugin in the Claude plugin marketplace, prepares analysis create flows, and it comes with four kinds of checks: path, trigger type, sub-template and output attribute. Looking things up is also part of its job. The skill is for listing analyses, searching them, reading them and resuming them. Creating an analysis from a prompt is listed under a different skill in the same plugin, idmp-ai.